**Error codes for tool search results in the Claude Messages API**

Code that handles an error in a tool search result from the Claude Messages API has four strings to account for. One is `"execution_time_exceeded"`, another is `"too_many_requests"`, and the remaining two are `"unavailable"` and `"invalid_tool_input"`. Anthropic's reference for the Messages endpoints groups this set of four under the type name `ToolSearchToolResultErrorCode`.